**`marketplace.json` and purging a synced plugin**

The `marketplace.json` entry of a repository-synced plugin is what a Claude Team or Enterprise Owner edits to remove a file from all of that plugin's versions, provided the plugin isn't the only one in its marketplace. The steps are:

1. Remove the plugin's entry from `marketplace.json` and sync the marketplace.
2. Check that the plugin is gone from the **Inventory** tab or **Plugins** page in **Organization settings**.
3. Add the fixed plugin back to `marketplace.json` and sync again.

Afterward, the Owner checks its availability and any group settings. A leaked password or key is changed first.